**Q: For convenience I wrote a small standalone Claude API call inside my eval script instead of importing the app. It's basically the same prompt. Good enough?**

"Basically the same" is the risk. A re-implemented call silently measures a different setup from the one you ship, so the runner must call the app's real entry point.

Then diff the eval's configuration against production, item by item:

- the system prompt
- the tool definitions
- the model version
- the sampling parameters
- the scaffolding, meaning the code around the model call

Compare each with what actually ships. If the eval script carries an older system prompt or a trimmed tool list, for example, its scores describe that other configuration, and nothing in the results will warn you about it.